**How Anthropic checks `bridge.claudeusercontent.com` connections**

`bridge.claudeusercontent.com` is the host for features that connect through the bridge, such as Claude in Chrome. For an organization with IP allowlisting enabled for Claude, Anthropic compares the address that each connection to this host arrives from with the organization's IP allowlist. When a proxy sends the traffic out through an address missing from the allowlist, Claude in Chrome and the other bridge-connected features stop working. The rest of Claude Desktop keeps working.